**Q: Are there any real numbers on how much context you save by running tool-result clearing, compaction and the memory tool together on the Claude API?**

Yes, from one demo. A Claude Cookbook notebook published March 20, 2026 ran all three on a research agent that read eight documents. Context peaked at 169,938 tokens, against 335,279 for the unmanaged baseline, and the session finished in 13 turns at 13,749 tokens. Its Python configuration used these beta features:

```python
betas=["context-management-2025-06-27", "compact-2026-01-12"],
context_management={
    "edits": [
        {
            "type": "clear_tool_uses_20250919",
            "trigger": {"type": "input_tokens", "value": 200_000},
            "keep": {"type": "tool_uses", "value": 6},
            "clear_at_least": {"type": "input_tokens", "value": 30_000},
            "exclude_tools": ["memory"],
        },
        {
            "type": "compact_20260112",
            "trigger": {"type": "input_tokens", "value": 180_000},
        },
    ],
},
```

Clearing drops old tool results, compaction summarizes the conversation, and memory keeps notes in external storage. The triggers of 200,000 and 180,000 tokens were tuned to make the effects visible, so don't read them as a production recommendation.